**`reply_mode` belongs to channels only**

`reply_mode`, the Claude Tag setting for how Claude takes part in a Slack channel, is stored only by a channel, and no settings level passes one on. On a workspace it is always null. In the beta Claude API, an update of a workspace that sends a value is refused, while one that sends null changes nothing. Null on a channel means that none is stored yet, so Claude follows the reply mode chosen in Slack, if one was, and `automatic` otherwise.